**Q: I keep seeing Aura Intelligence listed among Anthropic's customer stories. What does the company do, and where does Claude come in?**

Aura Intelligence is a small software company based in North America. It runs an AI-driven platform for what it calls Organizational Decision Intelligence (ODI), which means using data about workforces to support business decisions. Aura uses Claude in Amazon Bedrock, with AWS as the partner, to turn billions of workforce data points into a foundation for decision-making. Anthropic's case study names three kinds of customers for those insights: management consulting firms, private equity firms and hedge funds.